Darnell administers the web server at a small agency. A colleague has handed him a Zoom chat demo to put online behind the server that passes incoming requests on to internal apps, and he wants to know which paths to verify before calling it done.

That forwarding server is a reverse proxy, and the partner-built Zoom plugin in Anthropic's knowledge-work-plugins repository addresses it. The production checklist in its team-chat skill's deployment troubleshooting guide, written for Zoom Team Chat integrations, has two items about paths. The first says to confirm that the current UI routes are these:

```
/team-chat/user-demo
/team-chat/bot-demo
```

The second says to confirm that the reverse proxy correctly forwards this path pattern:

```
/team-chat/api/*
```

Darnell therefore has two checks to make: that the deployed app serves its interface at those two routes, and that requests under `/team-chat/api/` pass through his proxy to the app.